**Q: How do I tell the spend limit endpoint who or what the cap is for?**

Put a `scope` object in the body of `POST /v1/organizations/spend_limits`, the Claude API's beta Set Spend Limit method. It takes one of three shapes:

- `{"type": "user", "user_id": ...}` selects a single member of the organization.
- `{"type": "organization"}` has no ID field.
- `{"type": "workspace", "workspace_id": ...}` selects one workspace of a Claude Console organization.

Both `user_id` and `workspace_id` are strings holding tagged IDs, for example `user_01WxYzAbCdEfGhJkMnPqRsTu` for a member. Claude Enterprise organizations use `user`. Claude Console organizations use `organization` and `workspace`, which are in an early access preview requested through the Anthropic account team. Any other combination returns HTTP 400.